**What happens if the agent tries a tool I left disabled for the session? Does my permission policy get consulted?**

No policy is consulted. When an agent in Claude Managed Agents (beta) names a tool that isn't enabled in the session, the server denies the call outright. A permission policy governs when an enabled tool runs, so nothing is evaluated here. The tool-use event carries `evaluated_permission: "deny"` and has no `evaluation` object, which is the object that normally names the policy behind an outcome. A denial from the `auto` policy looks different, since it includes `evaluation` with a `reason_code`. In sessions with async tools, separate rules determine which calls to a non-enabled tool produce an event.